**When the command says "Your admin doesn't allow"**

Graduate student Nia wants her Claude Science code to reach a website that it can't reach from the lab workstation. The workstation is connected with remote control, so code runs in a sandbox that limits files and sites. She tries to turn the sandbox off:

```bash
~/.local/bin/claude remote-control --only-plugins claude-science --dangerously-skip-sandbox
```

The command stops with a message beginning "Your admin doesn't allow".

This message means an Owner of her Team or Enterprise organization added `"remoteTools": { "allowWithoutSandbox": false }` in **Organization settings > Claude Code > Managed settings**. The same setting blocks allowing Slurm jobs outside the sandbox. Nia can keep the sandbox on or ask an Owner. Without the sandbox, code can do anything she can on that machine, including deleting files and sending her passwords and data to anyone.